`POST /marketing/v3/campaigns` is the call that the canva-creator skill in Anthropic's small-business plugin gives for creating a HubSpot campaign. Its HubSpot staging reference sends `name`, `startDate`, `endDate`, `currencyCode` (taken from the Business context block) and a `utm` object with `source`, `medium` and `campaign`:

```
POST /marketing/v3/campaigns
{
  "name": "Summer Sale 2026 — Social",
  "startDate": "2026-06-01",
  "endDate":   "2026-06-30",
  "currencyCode": "<Currency from the Business context block, e.g. AUD>",
  "utm": {
    "source": "social",
    "medium": "owned",
    "campaign": "summer-sale-2026"
  }
}
```

The response's `id` is the campaign ID, a UUID, and Claude saves it so social posts can be associated with the campaign.